**Messages API advisor requests: ZDR and HIPAA eligibility**

A `/v1/messages` request that uses the `advisor` tool has a split data handling status. It is eligible for zero data retention (ZDR), with restrictions for Covered Models, and it is not eligible for HIPAA. The advisor tool is a beta Claude Platform feature in which a faster executor model consults a higher-intelligence advisor model mid-generation. Covered Models, such as Claude Opus 5.6, require 30-day data retention unless the organization qualifies to use them with ZDR, and that requirement also holds when a Covered Model serves as the advisor.